# Questions about shared limits on self-hosted Claude Code runners

Self-hosted environments, in public beta on Team and Enterprise plans, run Claude Code cloud sessions on runners that you operate. These answers cover what those sessions share.

**Does `--capacity` give each session a slice of the machine?**
No. It is a cap on the number of sessions a runner runs at once. CPU and memory are not divided, and the sessions on that runner all use the container's supply.

**How large should a process and thread limit be?**
Measure what one session needs, then multiply by the number of sessions under that limit and leave headroom. If a session peaks at 300 processes and threads and four sessions share the limit, the combined need is 1,200. Setting 2,400 accommodates builds that need double.

**What happens if that limit is too low?**
Once the sessions reach it, the kernel refuses new processes and threads. A command, build or test in any of the sessions can fail. The refused call returns `EAGAIN`, with the standard message `Resource temporarily unavailable`.

**Can I limit memory without containers?**
Yes. Under systemd, set `MemoryMax` on the runner's unit, and keep to one runner per host.

**Why only one runner per host in that setup?**
Repositories cloned under a `--base-dir` are shared by all runners that use that path on the same filesystem. As an example, with `--capacity 1` and no `checkout` hook, sessions from different runners on one repository can work in the same checkout simultaneously. Running several runners on one host requires a container for each.